The JFrog plugin is JFrog's official plugin for Claude Code, made by JFrog itself and listed in the Claude plugin marketplace. It links Claude Code to the JFrog Platform so that a team can manage, secure and govern its software supply chain. The listing also describes a goal for agents: giving them the context they need to build secure, compliant software.